# Preflight checklist: copying Claude Desktop on 3P data to a new device

Administrators can use this list before copying a user's Claude Desktop on third-party (3P) folders between devices configured by MDM or the Enterprise Admin Console.

**Stop first on some Windows devices.** With the MSIX installer, contact your Anthropic representative before copying if either is true:

* One or both devices have a Windows build below 22000 (for example, Windows 10).
* The old device's `C:\Users\<user>\AppData\Local\Packages\Claude_pzs8sxrjxfjjc\LocalCache` folder has a `Local\Claude-3p` or `Roaming\Claude-3p` folder.

**Match the device.**

* The platform (macOS, Windows, or Linux) and CPU architecture are the same.
* The OS user name and home-directory path are the same. Otherwise, Code sessions, scheduled tasks, plugins, and project folders stop working.
* Claude Desktop is the same version or newer.
* Credential dependencies are set up as before, such as a credential helper or other helper script, an AWS named profile, or a Google Cloud credentials file.

**Match the organization.**

* With MDM, the managed configuration is in place before Claude Desktop launches, and both devices set the same `deploymentOrganizationUuid` or neither sets it. A profile that only points to a bootstrap server counts as MDM.
* With the Enterprise Admin Console, there's no managed configuration to deploy. The user signs in to Claude with the same account and organization.

**Clear the way.**

* Quit Claude Desktop on both devices without signing out. Closing the window isn't enough.
* Delete any application-data directory on the new device, which removes anything the user created in it. If you copy on top of it and replace same-named files, chats made on the new device no longer appear in the app.